A consultancy is moving its greenhouse-climate analyzer to another cloud. The analyzer depends on Claude running scripts in a sandbox, and one experimental branch uses Claude Mythos Preview. Which destinations keep both working?

The feature in question is the code execution tool, which lets Claude run Bash and Python in a sandboxed container. It has stable status on four platforms:

- Claude API
- Claude Platform on AWS
- Claude Models on Google Cloud (Anthropic managed)
- Microsoft Foundry (hosted on Anthropic)

Claude Mythos Preview (`claude-mythos-preview`) has a shorter list: code execution for that model is supported on the Claude API and Microsoft Foundry. The consultancy therefore has four stable platforms to weigh for the tool in general, while the Mythos Preview branch should go to one of those two if it is to keep running code.